**Asked by a Compose beginner:** I have two folders for self-hosted Claude Managed Agents, one per release. When I roll back, which commands run in which folder?

**Answer:** After idle sandboxes have had time to save their memory store files, go to the new Compose directory and stop the sandboxes, then the rest of the stack:

```bash
docker compose stop sandbox
docker compose down
```

Next, switch to the old Compose directory, where the stack ran before the upgrade, and start it:

```bash
docker compose up --build -d
```

That command waits until the server is ready. If it fails, run `docker compose logs`. Finding `cannot downgrade` there means you stop and restore a database backup.